**Our design systems are moving from standalone Claude Design into Artifacts. I figured they'd arrive private and an Owner would share them one by one. Right?**

Not necessarily. On Team and Enterprise plans, design systems moved from standalone Claude Design (the app at claude.ai/design) can arrive already shared. Any published design system that wasn't private there is shared with everyone in your organization in Artifacts. The default carries over as well: if your organization's default design system moves, it becomes the default in Artifacts too, unless you've already set one in Artifacts. To check what ended up shared with everyone, look at Organization settings > Artifacts, under Design systems.